"Choosing a Claude model and effort level in Claude Code," Lydia Hallie's July 7, 2026 article, offers a way to decide which setting to change after Claude makes a mistake. If Claude had all the pertinent context, clearly tried, and still got it wrong, that signals the need for a more capable model. If the error came from skipping a file, not running the tests, or bailing on a refactor partway through, the remedy is a higher effort level, the setting for how much work Claude does.